Gustavo is trimming his team's approval rules down to the essentials. One entry looks like clutter to him, but his teammates depend on Claude automatically reviewing their pull requests, and he doesn't want those reviews to stop.

The file he is editing is the Claude Approvals policy file, `.claude/approvals.yml`, which sets who has to approve a GitHub pull request. The entry is `claude/code_review`, and it should stay in a rule that matches the files he wants reviewed. Keeping it there lets automatic Code Reviews continue in observe mode, where the check shows what the policy would decide, and also once the policy is enforced.

Both starter policies name it. This rule from "Keep two people on each change" matches all paths, and pull requests can get a billed Code Review through it:

```yaml
  - purpose: "A change takes two people."
    paths: ["**"]
    verdict: { claude: comments, seats: 2 }
    advisory: [claude/code_review]
```